**Getting Claude to follow your team's method**

A team often has its own way of handling a task and wants Claude to handle it the same way. What that calls for is a set of instructions, scripts, and resources that can be reused, and that Claude loads whenever they are relevant. Claude's feature for teaching it a task in this form is Skills.